# Decision guide: handling registered External Storage in the Claude API

This guide covers situations that arise after an organization has registered a bucket from its own cloud account as External Storage through the Claude API's beta organization endpoints. Each storage has a status, such as pending configuration, available, active or draining, and the status affects some calls but not others.

**The name is wrong or no longer wanted.** Call Update External Storage, `POST /v1/organizations/external_storage/{external_storage_id}`. It can rename the storage or clear the name, whichever status the storage is in.

**The storage is still pending.** Call `POST /v1/organizations/external_storage/{external_storage_id}/activate`. Activation verifies pending storage and makes it available.

**The storage has moved past pending.** Activating it has no effect. Available, active and draining storage comes back as it was, without any check.

**A delete on `draining` storage returned 400.** The request to `DELETE /v1/organizations/external_storage/{external_storage_id}` may still have started a removal, and such a removal can't be undone. Get the storage and look at `status.removal_started`. A value of true means that another delete, sent later, is needed to finish.

**An error reports `storage_capacity_reached`.** The details arrive as a `BetaStorageCapacityReachedErrorDetails` object, which has this shape:

```
error_code: "storage_capacity_reached"
field: string
```

Read `field` to learn which field of the request is at fault.